The 10x Genomics integration for Claude lets researchers create and manage single cell genomics analysis workflows by talking with Claude. It turns single cell and spatial analysis into a conversational workflow. Two kinds of use are typical: biologists analyze their own sequencing data, and core labs run batch processing. The integration comes as a desktop extension in the Claude Desktop App and is open to users who have a 10x Cloud Analysis account.